A backend developer writes a nightly job that downloads her company's Claude activity history. Her loop stops as soon as a batch comes back smaller than the size she asked for, a shortcut that worked on other services. The totals turn out too low.

With `GET /v1/compliance/activities` in the Claude Compliance API, a short page does not mark the end of the list. A page can hold fewer than `limit` activities while `has_more` is still `true`, meaning more activities remain to be fetched. The fix is to change the loop's exit condition: ignore how many activities the page contains, read `has_more` from each response, and keep paging until `has_more` is `false`.